The vendor-link form in Anthropic's Verification Portal, where a Claude customer requests zero data retention or Enterprise Frontier Safeguards (beta), draws mostly on other teams, so ask them early. The applicant supplies a government ID and a selfie unless their identity is already verified in the portal. Legal supplies the legal name and addresses, the registration country, number and date, and the majority owner with any record of ownership. Finance supplies at least one publicly available figure with its source: revenue, valuation, funding raised, or number of employees. Universities and public bodies can skip some of these items.